**Three causes of "sessions attached to it that this API cannot delete"**

The 409 "project was not deleted as it has sessions attached to it that this API cannot delete" comes from `DELETE /v1/compliance/apps/projects/{project_id}` in the Claude Compliance API, for projects in the new projects experience. Any of these triggers it:

1. A session the endpoint cannot delete, such as a thread connected to the owner's computer, or a thread session another user owns or started.
2. A chat connected to the owner's computer.
3. More than 5,000 sessions in the project.

The refused request deleted nothing. Sessions removed by an earlier request for the project stay deleted.